Requesting legacy zero data retention (Legacy ZDR) is unnecessary when the goal is to handle protected health information (PHI) with Claude in Microsoft Foundry. A different Anthropic arrangement serves that purpose, and it is called HIPAA readiness. Review its exclusions first, before PHI goes into any call. One of them concerns Claude Code: sessions run through Microsoft Foundry fall outside the arrangement, so keep PHI out of them.